**Oversized messages and bursts between Claude Code sessions**

Messages between Claude Code sessions used to get lost in two ways. An oversized message was dropped silently, and messages in a rapid burst beyond the receiving session's inbox capacity were reported as sent even though they were dropped. The size case became an immediate refusal in 2.1.235 on August 18, 2026, and the burst case followed in 2.1.236 on August 19, 2026. Both changes were made to `SendMessage`.